Box scores fetched by a cricket-statistics agent pointed to one season as a bowler's best. The stronger model it consulted recommended building the report around a different season, and the agent changed course without comment.

Silent switches like this are covered by the advice-handling block that Anthropic suggests for the advisor tool, a Claude Platform beta (header `advisor-tool-2026-03-01`, Messages API type `advisor_20260301`) that lets an executor model ask a higher-intelligence advisor model for guidance. When data the executor already retrieved points one way and the advice points another, the executor should make one more call that exposes the disagreement:

```text
I found X, you suggest Y, which constraint breaks the tie?
```

The block gives two reasons. The advisor saw the evidence but may have underweighted it, and a reconcile call costs less than committing to the wrong branch. The developer puts this block in the executor's system prompt, directly after the timing block.